**Claude Security plugin: scan findings are out of scope**

The Claude Security plugin for Claude Code scans a user's repository for vulnerabilities, but its security policy excludes the findings that a scan produces about that user's code from security reports. The policy's reasoning is that the scan is "best-effort by design." When the scan misses a vulnerability in the user's own code, the policy classes the miss as a quality issue and not as a vulnerability in the plugin.